**`scroll`: two needed inputs, two optional**

`scroll` turns the mouse wheel in `computer_toolset_20260801`, the Claude API computer use toolset. A call supplies `scroll_direction` (`"up"`, `"down"`, `"left"` or `"right"`) and `scroll_amount`, which counts scroll-wheel clicks and not pixels. `coordinate` and `text` (modifier keys) can be omitted; without `coordinate`, scrolling happens at the cursor.

```json
{
  "type": "tool_use",
  "id": "toolu_01Yc5h8UmZ2xNv4qA7bP9fRd",
  "name": "scroll",
  "toolset_name": "computer",
  "input": {
    "coordinate": [500, 400],
    "scroll_direction": "down",
    "scroll_amount": 3
  }
}
```